Security Guidance, a Claude marketplace plugin that warns about potentially unsafe patterns before Claude's edits proceed, gives an example of its advice in its listing. One warning that a user might see suggests a replacement call in order to prevent shell injection. The call that the plugin flags is:

```
child_process.exec()
```

The call that it suggests using instead is:

```
execFileNoThrow()
```